Fetching a file's bytes from `GET /v1/files/{id}/content` on Claude Platform on AWS demands no permission beyond the one for reading its metadata at `GET /v1/files/{id}`, so read-only principals are able to do both. The other file operations have one IAM action apiece: `POST /v1/files` uses `CreateFile`, `GET /v1/files` uses `ListFiles`, and `DELETE /v1/files/{id}` uses `DeleteFile`. The action shared by metadata and content is `GetFile`.